**Q: New to this. What's in the setup summary that Claude for Manufacturing gives after "set us up"?**

The setup summary from the `onboarding` skill is written in plain language. It says what is configured and what each live connector gives that specific plant. It has one line per file read in Step 2, the bulk document drop, saying what that file supplied. Commercial rates appear by state, who gave them and the date, never by value. One more line closes it: *"Paused RFQs, supplier quotes and dashboard links will be kept on a private Open work page the first time you need one."* RFQs are requests for quotation.